A marketing operations specialist named Kwame maintains a prompt that drafts product descriptions. It has grown into one long paragraph where instructions, catalog data and style notes run together, and he keeps adding sentences without a method.

The "Prompt engineering techniques" module of the Claude Academy course "Claude on Google Cloud" gives him four techniques to study. Following an introduction to prompt engineering, its lessons are "Being clear and direct", "Being specific", "Structure with XML tags" and "Providing examples". The XML tags lesson speaks to his tangle of instructions and data, and the examples lesson to his style notes. A quiz on prompt engineering techniques ends the module. The course is set on Google Cloud's Vertex AI, and its model is Claude Haiku 4.5.